Part 4 of the cold-start-interview skill, titled "Seed documents," is the part that the skill itself calls the most important. The skill is the setup interview for the commercial-legal plugin in Anthropic's claude-for-legal repository, and seed documents are the team's templates and recent signed agreements. Its stated goal for Part 4 is "to see positions in the wild — not just what they say their standard is, but what they actually sign."